**Copy-paste JSON for a tool that displays text mid-run?**

*Claude Fable 5, async agent. Want something I can drop in and be done.*

Here is the definition. It takes one required string, `message`:

```json
{
  "name": "send_to_user",
  "description": "Display a message directly to the user. Use this for progress updates, partial results, or content the user must see exactly as written before the task finishes.",
  "input_schema": {
    "type": "object",
    "properties": {
      "message": {
        "type": "string",
        "description": "The content to display to the user."
      }
    },
    "required": ["message"]
  }
}
```

Dropping it in won't finish the job, though. Claude Fable 5 rarely calls this tool unless the system prompt instructs it to, so add language telling it to call `send_to_user` between tool calls when it has content the user must read verbatim. Your app then renders `message` in its UI and returns a simple acknowledgement as the tool result.